A DevOps engineer named Wen maintains her company's Claude Code Managed Settings, the administrator-controlled configuration for Claude Code. Another admin manages connector permissions, which set the connectors and tools available to each Claude Enterprise custom role. A developer reports that a tool his role grants at "Always allow" is still restricted in Claude Code, and the two admins wonder whose configuration wins.

Neither one overrides the other by rank. Connector permissions and Claude Code Managed Settings compose by most-restrictive, so the stricter of the two applies in Claude Code. If Managed Settings restrict a tool, a generous role grant doesn't open it up. If connector permissions block a tool, looser Managed Settings don't restore it. Wen checks both places, Managed Settings and the role's Connectors tab under Organization settings > Roles, and changes whichever is stricter if the developer should have access.